Two models can appear on the output bill for one passage. Say the first model writes part of an answer, the turn is refused, and a different model takes over and begins the refused text from the start. The first model's output and the second model's output are each charged. That is how billing works when another model restarts refused text under Resumable Messages, which is a beta feature of the Claude API.